# Questions about official-sounding marketplace names in Claude Code

**Can my Claude Code plugin marketplace be called `agent-skills`?**
Only if it comes from a `github` or `git` marketplace source under `github.com/anthropics/`. A marketplace source is the object that tells Claude Code where to fetch the marketplace file. From anywhere else, the name is reserved.

**Which other official names follow that rule?**
The rest of the official list is `anthropic-agent-skills`, `anthropic-marketplace`, `anthropic-plugins`, `claude-code-marketplace`, `claude-code-plugins`, `claude-for-financial-services`, `claude-for-legal`, `claude-plugins-official`, `claude-tag-plugins`, `financial-services-plugins`, `first-party-plugins`, `knowledge-work-plugins`, and `life-sciences`.

**Are community names open to community members?**
They are not. Claude Code holds `claude-community`, `claude-plugins-community`, and `healthcare` under the same condition as the official names. The plugin directory names `anthropic-plugin-directory` and `claude-plugin-directory` are treated identically.

**Is a name acceptable whenever it is missing from those lists?**
No. Claude Code also rejects names that merely pose as official, such as `claude-plugins-v2` or `official-claude-plugins`. The error reads `Marketplace name impersonates an official Anthropic/Claude marketplace`.

**Why does a name with an accented letter get the impersonation error?**
Any non-ASCII character in a marketplace name falls under the impersonation rule. A name such as `café-tools` is rejected even though it mentions neither Claude nor Anthropic.

**What happens to a marketplace that was registered under an impersonating name earlier?**
It stops loading, and the plugins that belong to it stop loading with it.